**Q: Should every tool result I send back to Claude come with a "keep the user posted" note? It seems like the safest way to avoid dead air.**

**A:** Attaching it every time is more than you need. The problem is real: during a long chain of tool calls, a Claude agent may show nothing while a person sits waiting. Anthropic's pattern for the Claude API, in beta, is conditional. Your loop keeps a count of consecutive steps that put nothing in front of the user, and only after several of them does it add a turn-scoped system message, an instruction that holds until the next user message. The reminder then appears only when silence has actually built up. Cap it at two or three if the turn stays quiet, since Claude Sonnet 5.5 can mistake frequent text after tool results for a prompt injection.